**Q: I'm writing one parser for browser tool calls coming out of the Claude Messages API. What do the blocks for key presses, held keys, hovers and JavaScript have in common?**

All four follow one shape. `BrowserHoldKeyToolUseBlock`, `BrowserHoverToolUseBlock`, `BrowserJavaScriptExecToolUseBlock` and `BrowserKeyToolUseBlock` each carry:

- `type: "tool_use"`
- `id`, a string matching `^[a-zA-Z0-9_-]+$`
- `caller`, which says who invoked the call
- `input`, the action's own input object
- `name`
- `toolset_name: "browser"`

The `name` value tells them apart: it is `"hold_key"`, `"hover"`, `"javascript_exec"` or `"key"` respectively. The `input` type differs to match, so a block named `"hover"` holds a `BrowserHoverInput` and one named `"key"` holds a `BrowserKeyInput`.